`connector_id` is the path parameter of the Claude API's Get Connector endpoint, `GET /v1/organizations/connectors/{connector_id}`. Its type is string, and it holds the ID of the Connector to retrieve, which carries the prefix `mcpsrv_`. A Connector is a remote MCP server the organization has added. The endpoint is part of the beta Connectors API, offered only to Claude Enterprise organizations and not to Claude Platform (Claude Console) organizations or organizations with HIPAA readiness enabled.